**Auto-accepting edits, interrupting Claude and compacting conversations**

Switching auto-accept for file edits on or off in Claude Code took Shift + Tab from April 2, 2025, and completing a file or folder name took Tab. Conversations also began compacting automatically for infinite conversation length, a behavior toggled through `/config`. All of this came in version 0.2.47. Stopping Claude at once in Auto-accept mode needed only a single ESC press from version 0.2.70, released on April 17, 2025.